Tomasz runs infrastructure for a logistics firm. An automated job that his team retired still has a place in one of the company's Claude workspaces, and he wants to take it out. His script authenticates with an Admin API key, as his other scripts do, and he wonders whether that will work.

It will not. In the Claude Platform Organization API, the operation is Delete Service Account Workspace Member, and it does not accept Admin API keys. It requires an OAuth access token with the `org:admin` scope. Tomasz can get that token from a workload identity federation rule or by running this command:

```
ant auth login --scope org:admin
```

With the token, he sends a request whose path names both the workspace and the service account:

```
DELETE /v1/organizations/workspaces/{workspace_id}/service_accounts/{service_account_id}
```